**Should I write the current user's ID into the user profile's `metadata` before each Claude call?** *One company, fifty people, and I'd like Anthropic to be able to tell them apart.*

That's the wrong `metadata`. On the Claude API, a company gets one user profile, and it represents the company rather than whoever sent a given request. To identify a person, set `metadata.user_id` on the Messages request itself. The field lives in the request's own `metadata` object, which is separate from the `metadata` field on the user profile.

Keep sending the company's `uprof_` ID as usual and add `metadata.user_id` alongside it when a request comes from one person you can identify. The identifier is optional.